**Handover memo: you now own our Claude bash tool service**

Welcome aboard. Our service lists `{"type": "bash_20250124", "name": "bash"}` in its Claude API requests to `claude-opus-5-6`. Claude answers with `tool_use` blocks that name shell commands, and our code runs them. Here is what must stay true while you maintain it.

**We trust no command.** Whatever Claude asks for is what our application would execute, so we handle each request as untrusted input. Keep the bash session inside an isolated environment (a container or a virtual machine both qualify), and keep it on the least-privileged account capable of the work.

**Isolation has four companions.** Please don't drop any of them on the grounds that the container exists:

- Commands are checked against an allowlist prior to running. We avoid a blocklist because it misses anything its author didn't anticipate.
- The shell process has resource limits.
- Every command and its output are logged for audit.
- Secrets are redacted from output.

**One door for execution.** All commands travel through the same logging wrapper. It records the command first, runs it, and records the output on completion. That order matters: if a command hangs or takes the session down, the first entry has already been written. New code paths that call the shell directly would bypass the audit trail, so route them through the wrapper.

**Records must lead somewhere.** A bare command string is hard to investigate. Each entry includes whatever ties it to the request in our application, such as the end user and the `tool_use_id`.